A physics teacher asks Claude Code to make an interactive page showing projectile motion for her class. Looking at the result, she notices that the charting library it loads is fixed to one specific release, and that a newer release came out a few days ago. She wonders why the newest one wasn't used.

Her page is an artifact, and this matches a change in Claude Code 2.1.293. That release improved artifacts so that Claude pins libraries to exact versions two weeks old or older. The rule has two parts. The version is exact, meaning one named release is used. The version is also at least two weeks old, which leaves out a release published only days earlier. The slightly older, fixed version in her artifact is the behavior that 2.1.293 describes.